**When a review goes quiet**

Legal has the contract, nobody has commented on the design review, or a pull request is still waiting for its reviewer. In each situation Claude can keep watch from a Slack channel, sending a nudge if the review stalls and posting an update once the state changes, and it continues until the item closes. Pull requests need the channel's code connection, for example GitHub. This is approval chasing in Claude Tag.